About 72 hours after the request is when Anthropic deletes undelivered data on Claude Platform, while on every other platform the deletion can come as early as about a day after the request. Those times apply when your own Amazon S3 bucket hasn't received a request's encrypted prompts, responses, and model reasoning. Enterprise Frontier Safeguards, a beta feature, calls that data Sealed Safety Data.